Which Foundry hosting lets a given Claude model produce tokens faster? For Claude Mythos 5.2 or Claude Fable 5.2, it is Microsoft Foundry (hosted on Anthropic). For Claude Opus 5.5, it is Microsoft Foundry (hosted on Azure). No model appears under both, and the Messages API is the only API listed for either. The feature behind the speedup is fast mode, reached on Microsoft Foundry through a deployment of a model whose ID ends in `-fast`, with no `speed` parameter in the request.